**Keeping response headers away from a sandboxed client**

To stop a particular response header, for example `set-cookie`, from ever reaching a process running inside the Anthropic Sandbox Runtime (srt), the header's name goes into a strip list such as `["set-cookie"]`. Letter case does not matter when srt compares names, and it treats `-`, `_` and `.` as the same character. The setting that holds this list is `network.stripResponseHeaders`.